**`input_required` task status (MCP Tasks extension)**

`input_required` is a task status in SEP-2663, the Model Context Protocol (MCP) Tasks Extension proposal created 2026-04-27. It means that the task, a server-side record of an asynchronously processed request, cannot proceed until the server gets input from the client. The `tasks/get` response lists the outstanding requests in its `inputRequests` field. Inspecting that field is a MUST for the client. Answering is a SHOULD, done through the `inputResponses` field of subsequent `tasks/update` requests. The SEP is Final and kept as a historical record, so the current specification governs.